**Q: I've used other clients for batch jobs and expected `client.batches()` in the Anthropic Rust SDK. Where are message batches, and how do I cancel or remove one?**

Message batches sit under messages, at `client.messages().batches()`. Three methods return a `MessageBatch` when awaited:

- `create(BatchCreateParams)` sends `POST /v1/messages/batches`.
- `retrieve(BatchRetrieveParams)` sends `GET /v1/messages/batches/{message_batch_id}`.
- `cancel(BatchCancelParams)` sends `POST /v1/messages/batches/{message_batch_id}/cancel`.

Cancelling and deleting are two different calls. `delete(BatchDeleteParams)` sends `DELETE /v1/messages/batches/{message_batch_id}` and hands back a `DeletedMessageBatch` instead of a `MessageBatch`. To see your batches, `list(BatchListParams)` sends `GET /v1/messages/batches` and returns a `Page<MessageBatch>`.